**Turning on refusal fallbacks with curl**

*I'd love a working example. I want Claude Fable 5.2 as my main model, with Opus 4.8 stepping in whenever Fable's safety classifiers say no. What do I send over raw HTTP?*

Two additions to a normal Messages API request do it. Refusal fallbacks are in beta, so add the header `anthropic-beta: server-side-fallback-2026-07-01`. Then put a `fallbacks` array in the body, holding an object that names the backup model:

```bash
curl -s https://api.anthropic.com/v1/messages \
  -H "Content-Type: application/json" \
  -H "x-api-key: $ANTHROPIC_API_KEY" \
  -H "anthropic-version: 2026-10-21" \
  -H "anthropic-beta: server-side-fallback-2026-07-01" \
  -d '{
    "model": "claude-fable-5-2",
    "max_tokens": 16000,
    "fallbacks": [{"model": "claude-opus-4-8"}],
    "messages": [{"role": "user", "content": "Hello"}]
  }'
```

After a policy decline by `claude-fable-5-2`, the API runs the same request on `claude-opus-4-8` inside this one call.